**Why a `publicInternet` sandbox can still refuse to start**

Allowing the public internet doesn't allow everything. If a self-hosted Claude Managed Agents sandbox on Kubernetes manages to connect to the cluster's API Service or to a cloud metadata service, it doesn't start, whichever `egress.mode` you set. With `closed` or `gateway`, the list of forbidden destinations grows to include internet addresses and DNS servers. The mechanism that tries these connections and holds the sandbox back is called the startup checks.